**I'm matching a deck to the Botanical Garden theme from Anthropic's theme-factory skill. I assumed from the name that it's all shades of green. Is that right?**

No, only one of its four colors is green. Botanical Garden, a theme in the theme-factory skill of the anthropics/skills GitHub repository, defines these colors, each with a hex code:

- Fern Green, `#4a7c59`, is a rich natural green.
- Marigold, `#f9a620`, is a bright floral accent.
- Terracotta, `#b7472a`, is an earthy warm tone.
- Cream, `#f5f3ed`, is for soft neutral backgrounds.

To match the theme, use Cream for backgrounds and Marigold as the accent, alongside Fern Green and Terracotta.